The instrument-data-to-allotrope skill in Anthropic's Bio-Research plugin lists five cell counting entries with native parsers in the allotropy library, each identified by a Vendor enum value. Beckman Coulter Vi-CELL BLU is `BECKMAN_VI_CELL_BLU` and takes .csv files. Beckman Coulter Vi-CELL XR is `BECKMAN_VI_CELL_XR` and takes .txt, .xls and .xlsx. ChemoMetec NucleoView NC-200 is `CHEMOMETEC_NUCLEOVIEW` and ChemoMetec NC-View is `CHEMOMETEC_NC_VIEW`, both with .xlsx. Revvity Matrix is `REVVITY_MATRIX`, with .csv.